**Q: My Python script does `for event in runner:` with `stream=True` on Claude's tool runner, and what I get aren't events. What am I missing?**

A second loop. When the Python SDK's tool runner (beta) streams, the outer iteration yields one `BetaMessageStream` per turn, and the events live inside that stream. Nest the loops like this, where `calculate_sum` is a tool you defined with the `@beta_tool` decorator:

```python
client = anthropic.Anthropic()

runner = client.beta.messages.tool_runner(
    model="claude-opus-5-6",
    max_tokens=1024,
    tools=[calculate_sum],
    messages=[{"role": "user", "content": "What is 15 + 27?"}],
    stream=True,
)

for message_stream in runner:
    for event in message_stream:
        print(event)
    print("message:", message_stream.get_final_message())

print(runner.until_done())
```

Once a turn's events are consumed, `get_final_message()` returns that turn's accumulated message. The script closes with `print(runner.until_done())` after the loops.